Take a folder at `/memories/research` that holds a dozen notes. A request to remove it succeeds and takes all twelve notes along, and a request to retitle it `/memories/sources` also succeeds. A request to replace text or add a line at that folder path should come back as a "file does not exist" error, even though the folder is there. In the Claude API memory tool, where your application executes Claude's file requests, the first two commands are `delete` and `rename`, and the two that fail are `str_replace` and `insert`. Only the root, `/memories`, is off limits to `delete` and `rename`.